Seeing the current model's name and the percentage of context used while working in Claude Code takes a line of text under the prompt, produced by a command you supply. A `jq` one-liner that reads the model's display name and the context window's used percentage is enough. The setting that holds this command is `statusLine`, written in `settings.json` like this:

```json
"statusLine": {
  "type": "command",
  "command": "jq -r '\"[\\(.model.display_name)] \\(.context_window.used_percentage // 0)% context\"'",
  "padding": 2
}
```